**`workspaces.members.add()` compared with `service_accounts.workspaces.add()`**

Both Claude Admin API methods create a workspace membership, but they start from different objects. `workspaces.members.add()` is for users: the workspace ID is positional and the person is named in `user_id`. `service_accounts.workspaces.add()` is for service accounts: the service account ID is positional and the workspace is named in `workspace_id`. The second method requires an `org:admin` OAuth token. In the Python SDK, each takes `workspace_role`.

```python
client.beta.organization.workspaces.members.add(
    ws.id, user_id="user_...", workspace_role="workspace_developer"
)
client.beta.organization.service_accounts.workspaces.add(
    sa.id, workspace_id="wrkspc_...", workspace_role="workspace_developer"
)
```